EFS verification comes in three forms on Claude Platform, and the bucket decides which one a platform offering Enterprise Frontier Safeguards (EFS) uses. With a bucket that the platform holds, it watches for new objects under `slab/` or `safeguards-data/slab/`. If another workspace already sends data to that bucket, it follows "Check your setup" in the EFS setup guide instead. With a bucket that the customer holds, it runs the check for a linked workspace.